Breaking changes need migration paths, components should be composable rather than rigid, teams should not have to reinvent the wheel, and "if it's not documented, it doesn't exist." These four ideas are labeled, respectively, version and migrate, flexibility within constraints, consistency over creativity, and document everything. Together they form the principles of the design-system skill in the Design plugin from Anthropic's knowledge-work-plugins repository.